**What not to bake into a runner image**

Neither the runner's starting secret nor `/var/lib/claude-runner-started` belongs in the VM image of a Claude Code self-hosted runner. The example systemd unit makes that directory itself during its start, and the secret arrives on each machine separately. Its place is the VM's first-boot step, where you also add the hosts entry that maps the proxy's name to its address and, after both are done, start the runner unit. This setup is for Linux VM runners that use the self-hosted Agent Proxy, which is in public beta.